The sprint estimate reads "enable safeguards: one hour." A developer at a century-old elevator manufacturer wrote it for a parts-lookup assistant on Claude Platform, picturing a setting that any admin can flip.

Enterprise Frontier Safeguards (EFS), currently in beta, can be turned on only by companies that Anthropic has approved. On Claude Platform, Claude Platform on AWS and Claude Models on Google Cloud (Anthropic managed), approval starts with an application in the Verification Portal, the site where companies apply to Anthropic programs. The program is intended for established organizations that Anthropic can verify from public records, and review can take several weeks. The realistic ticket is "submit application," with dependent work scheduled after that wait. One shortcut exists: if the Claude Console's Programs page already shows **Enterprise Frontier Safeguards**, the company is already eligible.